**When a plugin starts acting differently**

Recruiters at a staffing agency report that their Claude plugin formats candidate summaries differently today. Its maintainer, Adaeze, chose no new version herself and wants to know whether the version handed to members changed anyway.

The Compliance API records `claude_plugin_served_version_updated` when a plugin's served version, the version members are given, is updated. This happens in three ways. An administrator or the plugin's owner chooses a version; a saved or synchronized version becomes the served version; or an accepted library submission is published into the plugin. Any of the three could explain what the recruiters see.

```http
GET /v1/compliance/activities?activity_types[]=claude_plugin_served_version_updated
```

The creation of a new version is a different activity type, `claude_plugin_version_created`, so Adaeze filters on the served-version type for this question.